Before launching a restaurant reservations agent, a developer tries to prove that the MCP gateway rejects bad tokens. He has been hand-editing tokens and sending them one at a time, and he doubts he has covered much.

Self-hosted Claude Managed Agents ships a command for this. `check-gateway` sends an MCP gateway both valid and invalid agent identity tokens, the short-lived JWTs that name an agent:

```bash
./cma-server check-gateway -config check-gateway.yaml -agent agent_011CYm1BLqPXpQRk5khsSXrs \
  -url https://mcp-gateway.example.com/tickets
```

`-config` points to a settings file made for the command. It holds the server's `mcp` and `agent_identity` sections, plus `limits.mcp_call_timeout` if set, with `key_file` changed to the key's local path. `-agent` takes the ID of an agent that the gateway allows, and `-url` is the address to test, which he changes to his own. Run the command with `sudo` if root owns the signing key.